**Where do an imported project's files end up once I merge it into my existing project?**

They stay where the import put them. In Claude Desktop on third-party (3P), the files that the import brought for the duplicate remain in its folder, which is in `~/Claude/Projects` by default. That folder carries the project's name, and the import adds a number such as `(1)` if a folder with that name already exists. What varies by version is whether your existing project gets the folder. In Claude Desktop 20.10192.0 or later, the merge adds it to the existing project if the folder holds files. Earlier versions don't add it, so you add it yourself.